A researcher serves large log files and nested project folders through a Model Context Protocol (MCP) server. She wishes a client could fetch only part of a file or browse one folder level at a time, and she has improvised custom tools to do both.

Her needs match work that the MCP roadmap of 2026-11-16 mentions under "Improved Primitives." The File Uploads Working Group continues on scoped file operations and on filesystem-like resource semantics, specifically range reads and hierarchical listing. Range reads correspond to her partial-file case, and hierarchical listing to her folder browsing.

The roadmap describes this as continuing work and reflects current thinking, not firm commitments, so it may be delivered differently or deferred. The File Uploads Working Group is the place for her to follow progress or describe her use case.